**Q: My report is full of charts and graphs. I assumed sending a PDF through the Claude API only picks up the words, so do I have to describe the figures myself?**

That assumption is mistaken. Sending a PDF to Claude as a base64 document block in the Claude API works for both the text and the visual elements of the file, such as charts and graphs. A document block is a message content item that carries the PDF encoded as base64. In Python, with the encoded file in `base64_string`, it looks like this:

```python
{"type": "document", "source": {"type": "base64", "media_type": "application/pdf", "data": base64_string}}
```

Put that block in a user message together with a text block containing your question, which can be about the written content or the figures.